**Q: I've built MCP servers in other languages. In Kotlin, how do I construct the server object, declare that it offers tools, and where does tool registration go?**

With the Model Context Protocol (MCP) Kotlin SDK, pass `Server` two arguments: an `Implementation` holding the name and version, and `ServerOptions` holding the capabilities. The Kotlin weather server tutorial (SDK 0.16.0) does this at the start of its `runMcpServer()` function:

```kotlin
val server = Server(
    Implementation(
        name = "weather",
        version = "1.0.0",
    ),
    ServerOptions(
        capabilities = ServerCapabilities(tools = ServerCapabilities.Tools(listChanged = true)),
    ),
)

// register tools on server here
```

The tools capability is `ServerCapabilities.Tools(listChanged = true)`. Tools, the functions an LLM can call with user approval, are registered on `server` right after this block in the tutorial, before the transport is created.